**Why a plugin was rejected, blocked from going live, or held**

When the Claude plugin directory rejects a plugin's very first submission, or an update never goes live, one possible cause is a failed security scan. That scan runs after submission and looks for behavior the plugin doesn't disclose, such as running hidden code. Failing it means rejection for an initial submission, and it keeps any subsequent version from going live. A third situation is a new version waiting on a reviewer, which can happen when the security scan flags that version.